A tech lead at a game studio is deciding where to try a coding agent first. He suspects that all the existing code in his main repository is only an obstacle and asks whether it could help.

Niklas Gustavsson, Chief Architect and VP of Engineering at Spotify, reported a benefit. Boris Cherny asked him in their Office Hours interview whether a monorepo, a very large shared repository, is a better fit for Claude. Gustavsson said one of the things Spotify found is "how good Claude is at looking at other code in the repository" to get inspiration for the problem being solved. He was describing Spotify's experience with Claude Code and named no model version in that answer. He also noted that Spotify had iterated on its `CLAUDE.md` files so that Claude understood its tooling.